A sales-assistant agent suddenly starts quoting an old discount rule. The developer sees that its saved note on pricing was altered, but can't tell when or by whom, and is considering building a change log table.

Claude Managed Agents already records this for memory stores, its beta feature for notes (memories) that persist across sessions. Each mutation to a memory produces a memory version, an immutable record whose ID looks like `memver_...`. The version endpoints serve three purposes: auditing who changed what and when, inspecting or restoring an earlier snapshot, and scrubbing sensitive content from history with redact. To see one memory's history, newest first, in the Python SDK (`mem` is the memory, `store` its store):

```python
versions = client.beta.memory_stores.memory_versions.list(
    store.id,
    memory_id=mem.id,
)
for version in versions:
    print(f"{version.id}: {version.operation}")
```